An engineer at a managed service provider runs a cleanup on a client's machine, gets the words "NOT cleared", and wonders whether to empty the whole folder instead. He shouldn't. The `clear-addin-cache` scripts in Anthropic's claude-for-msft-365-install plugin remove one sideloaded Office add-in manifest by its ID. When the ID matches nothing, the script prints **NOT cleared** and exits non-zero. That result is not success: it means a typo or an add-in that was already removed.

The plugin's `debug` command says to re-run with no arguments, which lists every registered add-in, and copy the ID from the list:

```bash
./scripts/clear-addin-cache.sh
```

```powershell
.\scripts\clear-addin-cache.ps1
```

It also warns against escalating to a folder-wide wipe on the strength of a miss.